**We've been an Anthropic partner for a while now, and a colleague mentioned there's somewhere to grab templates. I assumed that meant going back through the application for the Claude Partner Network. Is that right?**

No, the application is the route for organizations that want to join the Claude Partner Network, Anthropic's program for partners building an enterprise AI practice. A partner that already works with Anthropic uses the Partner Portal instead. You log in to the portal, and it gives access to resources, templates and playbooks. Anthropic's partners page at claude.com/partners lists the two side by side: "Join the network" for applicants, and "Partner Portal" for those already working with Anthropic.